**Server logs show more traffic than the developer portal**

When an MCP server's logs record more activity than the dashboard at claude.ai/directory/manage reports, the gap can be expected. Anthropic cannot see connections made from non-Claude MCP clients, nor local servers that run on someone's own computer. Only traffic from Claude surfaces such as claude.ai, Claude Desktop and Claude Code enters the beta health and usage metrics for Claude directory servers.